# Troubleshooting: zero scores and missing tools in `claude plugin eval`

This entry covers setup failures in Claude Code plugin evals (v2.1.269 or later). A scaffold script is the Bash script named in a case's `context.scaffold_script`. A mock is a Markdown file that answers in place of an MCP tool.

**The run shows `scaffold failed` and scores 0.**
The script either returned a non-zero exit code or passed the 120-second limit. If it works in your terminal, check what it expects from the environment. It starts in the empty workspace with only your shell's `PATH`, `HOME` set to the run's temporary home, `TMPDIR`, and a few constants such as `TERM=dumb`. Neither your other shell variables nor the case's `EVAL_*` variables reach it.

**The script succeeded, but its settings had no effect.**
Project configuration written by the script isn't loaded. Scaffolding is for files and git state only.

**The run aborted after an MCP call.**
There are two causes to check:

- The call broke the mock's `expect:` block, the frontmatter guard on tool input. The run aborts with score 0 and records the reason. This may be the case working as intended, since `expect:` asserts what the plugin asked the server to do. A grader with `target: mock_calls` grades the calls themselves.
- Too many calls went to `type: agent` mocks, in which the judge model (`--judge-model`) plays the server by following instructions in the file's body. All such calls in a run draw on one budget of four times the case's `max_turns`, and the first call beyond it aborts the run with score 0.

**Claude never had the server's tools.**
Look at the case's `mocked:` progress line. `plugin_<plugin>_<server>[not started: no mock]` means that substitute server has no mock files.